While auditing an old provisioning script, a platform administrator named Kofi finds that it still creates agents on `claude-opus-4-5-20251101`. He wants to know whether that line can stay. The script calls Create Agent (`POST /v1/agents`), the beta Managed Agents endpoint of the Claude API.

Both `claude-opus-4-5` and the dated `claude-opus-4-5-20251101` are deprecated and will reach end-of-life on January 22, 2027. The recommended replacement for either one is `claude-opus-5-5`, described as powerful intelligence for coding, knowledge work and long-running agents.

Kofi searches his repositories for both strings and changes the request body ahead of that date:

```json
{"name": "nightly-reporter", "model": "claude-opus-5-5"}
```

The call keeps sending `managed-agents-2026-04-01` in the `anthropic-beta` header, which the endpoint requires while in beta.